**Two tunnels share a cluster that may be breached**

Imagine a cluster that holds installs of two Claude Enterprise MCP tunnels, and the team suspects an intruder got into it. Both tunnels need a response, because every tunnel installed on a suspect cluster or host is in scope. A suspected intruder in an Owner's account, or in an Owner's session, is treated as a compromise too. The procedure to follow in all of these situations is the MCP tunnel compromise response.